An API key is the alternative to `ant` CLI sign-in for authenticating to the Claude API, for example when starting with Claude Managed Agents (beta). Create the key, then export it:

```bash
export ANTHROPIC_API_KEY="sk-ant-..."
```

This sets the variable for the current shell session only. Both the Anthropic SDK and the `ant` CLI read `ANTHROPIC_API_KEY` automatically.